**Q: Where does `/portfolio-status` in the litigation-legal plugin get its data?**

From two files in the plugin's config directory. The matter log is the source of truth, and the plugin's `CLAUDE.md` holds the counsel's risk calibration:

```
~/.claude/plugins/config/claude-for-legal/litigation-legal/matters/_log.yaml
~/.claude/plugins/config/claude-for-legal/litigation-legal/CLAUDE.md
```

The skill, part of Anthropic's claude-for-legal repository, tells Claude to load `CLAUDE.md` first, because the risk calibration defines how to read the `risk:` field and is needed to interpret the risk and materiality fields correctly. Claude then parses `_log.yaml` and builds the rollup from the matters recorded there.